**What a skill is in the Agent Skills standard**

Agent Skills is an open standard for giving agents specialized knowledge and workflows. Its basic unit is the skill, and a skill takes the form of a folder. Inside that folder is a file named SKILL.md, which teaches an agent a task. The folder also holds whatever scripts or reference material the agent needs. A skill therefore combines two kinds of content: the SKILL.md file that does the teaching, and any supporting files that go along with it.

It helps to separate the standard from the things built with it. Agent Skills is the name of the standard, while a skill is one particular folder, with its SKILL.md file, that someone has written to teach a task.

The standard itself was the subject of a donation. On Oct 22, 2026, Anthropic reported that it had given Agent Skills to the Agentic AI Foundation. In that same announcement, Anthropic addressed the individual folders that authors produce, stating that a skill written for one agent is not bound to a single vendor. By Anthropic's account, then, an author who prepares a SKILL.md file and its supporting scripts with one agent in mind has not tied that work to one vendor.